**Q: I see `capability_rejected: prompt_too_long` in an error from Claude apps gateway. What is that string?**

That is a `capability_rejected:` token. Claude apps gateway, Anthropic's self-hosted gateway, substitutes these stable tokens for the error wording that cloud providers return, and `capability_rejected: prompt_too_long` is one example.

The substitution matters because most of Claude Code's automatic retry logic, which resends a request after the upstream provider rejects part of it, works by matching the text of the error. A gateway that wraps upstream errors in its own envelope would normally break that matching. A message that carries a stable `capability_rejected:` token is the exception, so Claude Code still recognizes the error when it arrives through Claude apps gateway in that form.